Suppose an organization owner needs usage from five months ago. The **Usage** section of the **Analytics** page in the Claude government organization admin portal cannot show it, because its longest window is **90 days**. Older days are available on the beta **Breakdown** tab instead. Since each date range there is capped at 31 days, a longer historical period has to be viewed as several ranges.